**I dropped `gcp-key.json` next to `docker-compose.yml` for self-hosted Claude Managed Agents. Which path do I put in `.env`, `./gcp-key.json`?**

Use the path inside the container, which exists only after you mount the file. The location you picked is right. Next, add a line such as this one to the `x-server-mounts` list in `docker-compose.yml`:

```yaml
- ./gcp-key.json:/etc/cma-server/gcp-key.json:ro
```

The part after the first colon, `/etc/cma-server/gcp-key.json`, is the in-container path. Give that path as the variable's value in `.env`, or as the value of the setting that names the file. A variable also needs its name in the `environment:` list of the `cma-server` service. Then run `docker compose up -d`.

Upgrades replace `docker-compose.yml`, so add the mount to the new release's file again before starting that stack.